A support agent can keep checking refund figures without being told to "verify twice before submitting." In a sample prompt targeting Claude Opus 5, that older rule was swapped for a tighter one:

```text
Before submitting a refund or an escalation, re-fetch the order and confirm
every figure in your reply matches the fresh lookup.
```

Only the extra pass over the reply disappeared. The edit was proposed by `/claude-api prompt-audit`, the Claude Code command that reports text written for a different model.